**Keeping the database credential on the host side**

Giving a Claude Managed Agents agent access to MongoDB raises the question of where the database credential lives. In the notebook of Anthropic's fraud-review cookbook, the package README for `mongodb_on_cma` says the answer is the developer's side: handlers running on the host execute `pymongo`, so neither the agent context nor its sandbox runs the driver or holds the credential. The cookbook's Path B works differently, because its self-hosted Docker sandbox sets the credential as an environment variable in the container. In both arrangements the credential is `MONGO_URI`.